**Can I preview what gets sent to Claude Code before handing off a fix?**

*Our agent on self-hosted Claude Managed Agents was flagged by risk detection. I'm open to letting Claude Code handle the change, but I don't forward prompts I haven't read.*

You can read it first. In the **Fix with Claude Code** area, click **Show full prompt** to display the prompt. When you're satisfied with it, use **Open in** to pass it to Claude Code. If you'd sooner make the edit yourself, click **Open agent** and change the agent directly. Whichever route you pick, update the agent's existing sessions afterward, since they keep the tools they started with.